`message.content` in the Anthropic TypeScript SDK contains the content blocks of a Claude API reply, where `message` is the awaited result of `client.messages.create`. Each block has a `type`. A `for...of` loop walks through them, a comparison against `"text"` selects the text blocks, and `block.text` supplies what Claude wrote.

```typescript
for (const block of message.content) {
  if (block.type === "text") {
    console.log(block.text);
  }
}
```